Interacting with connected industrial infrastructure through Claude is the use that one Claude marketplace connector sets out for engineers, system integrators, developers and production teams. That connector is IronFlock. Its listing frames the role as closing the gap between AI and industrial operations for people in those four groups.